**Letting users preview single-cell QC outputs**

So that users can preview quality control results directly, files like `qc_metrics_after_filtering.png` should be copied one by one rather than as a whole results directory whenever Claude copies them for user access. This guidance appears in single-cell-rna-qc, the single-cell RNA-seq QC skill that Anthropic publishes in the Bio-Research plugin of its anthropics/knowledge-work-plugins repository on GitHub.